Citations, the Claude API feature that attaches supporting document passages to Claude's claims, improves the quality of what gets cited. Anthropic's evaluations compared it with purely prompt-based approaches, in which the prompt alone asks Claude to cite sources. In those evaluations, the feature was significantly more likely to cite the most relevant quotes from the documents.